The **Sign in to your organization's gateway** screen can appear when you run `claude` to start Claude Code in an organization that uses an LLM gateway, a proxy between Claude Code and the model provider. On that screen, press Enter and sign in with your company account. A different login screen calls for a different step: ask your administrator how to sign in, or configure the gateway in Claude Code yourself.